**We're charting artifact creation from the Claude API's beta organization analytics across August 2026. I assumed Claude Code and Cowork artifacts are counted for the whole month, each under its own type. True?**

Neither assumption holds. In the beta organization Analytics API's artifact activity data, Claude Code and Cowork artifacts report under the MIME type `text/html`, not under separate types of their own. They are also counted only from 2026-08-17 onward. Days before that date contain claude.ai chat artifacts only. A chart spanning August 2026 therefore covers different things on either side of the 17th: chat artifacts alone through 2026-08-16, and Claude Code and Cowork artifacts included from 2026-08-17.